**Why can't I delete a Draining storage destination on Claude Platform on AWS?**

*No workspace uses this S3 bucket anymore. Can I revoke Anthropic's access and move on?*

Don't revoke it. With Enterprise Frontier Safeguards (EFS, in beta) on Claude Platform on AWS, a storage destination can't be deleted once a workspace has used it. It therefore keeps showing as **Draining**, the status for a bucket that a workspace used before and none uses now. Plan to keep your customer-owned Amazon S3 bucket and Anthropic's access to it.

The general rule for a **Draining** S3 destination is that if you can't delete it, you talk to your Anthropic account team before you remove Anthropic's access.